**A teammate says Claude's Admin API will refuse any IP allowlist update that cuts off production servers. True?**

No, the safeguard is much narrower. On a write to the IP allowlist endpoint (beta), the API checks only that the new list still includes the address the request is sent from. It doesn't protect production servers, offices or other systems, so a list that keeps your automation host and drops everything else passes. Even that one check runs only while the allowlist is on; with it off, nothing confirms that your own address survives. Undoing a mistake isn't always possible either: a removed range that is over the allowlist limits can't be added back. Compare the new list with the current one before sending.